**Q: I've reviewed plenty of demand letters that misstate the law. How does Anthropic's cease-desist skill handle the authorities a sender cites?**

It flags them for checking and does not validate them. In the triage memo produced by the cease-desist skill in the claude-for-legal ip-legal plugin, each citation under "Legal basis cited" gets two inline tags. One is `[SME VERIFY: applicability / currency / jurisdiction]`, which marks it for verification by a subject-matter expert. The other shows where the citation came from: Westlaw, user provided, model knowledge — verify, or web search — verify. The template adds the warning "Do not rely on any citation here without independent check." The skill does not autonomously call the sender's claim valid or invalid.